A user reviewing proposed TRES Finance rollup rules gets a report to open: a standalone `.html` file in the working directory, for example `rollup-rules-proposal.html`, whose path Claude provides. The report is kept compact, with a target of under 4000 tokens of body. Its styling and layout are not generated fresh. They are copied unchanged from `references/proposal-html-template.html`, and actual data rows go in place of the `<!-- PLACEHOLDER -->` comments. This report is the output of tres-rollup-rules, a skill in the TRES Finance plugin for Claude Code.